**Project tags supposedly on by default. Nothing looks different. Why?**

That is the expected behavior until an Owner acts. Project tags, which lets people label projects, chats, and sessions with codes their organization already uses, is on automatically for eligible Claude Enterprise organizations. However, nothing changes until an Owner selects Create tag, found in Organization settings > Organization > Tags. If your organization is eligible and you see no difference, ask an Owner whether they have taken that step, since Anthropic's changelog names the Owner as the one who does it.